A bookkeeper at a small landscaping firm has a free hour on a Friday afternoon. She wants to watch someone carry a piece of work all the way through with an AI tool, and she has no patience for installing things or finishing a course first. Anthropic's webinar "Claude Cowork in an Hour: Where do I start?" fits that slot. It is available on demand, so she can watch it when she chooses, and it lasts one hour. During the session a few Claude Cowork tasks are run from start to finish. Anthropic lists no prerequisites and no setup for it. The featured speakers are Matt Piccolella (Product at Anthropic) and Amelia Pedone (Customer Success at Anthropic). Anthropic says that by the end of the hour a viewer will know how to run a first real task and exactly where to go next.